**Will the Compliance API backfill data after a pause?**

*We're thinking of disabling Anthropic's Compliance API for a few weeks while we rebuild our integration. I assume everything from those weeks gets filled in once we re-enable it?*

No, that assumption is wrong for activity and transcripts. Anything of those kinds that isn't captured while the Compliance API is off can't be recovered later, so the pause leaves a permanent gap. When you turn the API back on, Activity Feed recording and, for Claude Enterprise organizations, local session transcript capture both resume from that moment.

Access Transparency events behave differently. If your organization is enrolled, they are still recorded during the pause, and the Activity Feed returns them once the API is on again. If you want an unbroken record of activity and transcripts, leave the API on during the rebuild.